**Q: I run a small charity and keep hearing about Claude for Nonprofits. What is it supposed to be for?**

Claude for Nonprofits is Anthropic's offering for nonprofit organizations, built around its AI model Claude. Anthropic describes three uses for it: funding a mission, changing how an organization runs, and building new tools or services for the communities a nonprofit serves. The company says the offering was designed in collaboration with nonprofits, so that teams can speed up their most important work on day one. It also says small teams can use Claude to bring expertise in-house and take on problems they used to pass up or pass along.